Will someone with the Owner or Primary Owner role need to add a certificate authority (CA) in claude.ai for your Claude Enterprise MCP tunnel? Yes, if the CA is one that you create, which is true of the options named "your own CA" and "your own server certificate". You make the CA, and that person adds it afterward. The step falls away only with the setup token option, where the tunnel stack's setup component handles both the creation and the adding.